A tour operator's developer, Stefan, lets Claude search excursions through an MCP server. A traveler asks for a two-hour trip in Germany under fifty dollars, and the search comes back empty although such trips exist. His tool's inputs, the values Claude supplies on each call, are a duration, a maximum price, and a country, and none has a description.

Inputs that have a unit or a format need particular care. A duration could be in minutes or hours. A price could be in dollars or cents. A country could be a name (Germany) or a code (DE). Claude never sees the tool's code, so it can't check which one Stefan chose. He should give each input a description that names the unit or format. With the MCP Python SDK, he does so by wrapping the type in `Annotated` and adding a Pydantic `Field` with a description.